FMP's listing in the Claude marketplace names two uses for the plugin: financial analysis and investment research. The listing also makes a claim about quality, saying the plugin offers "trusted, institutional-quality data." That description is the listing's own characterization of the real-time and historical market data that FMP delivers to Claude through its tools.